**Q: Got a `group_member_addition_failed` event. Safe to assume nobody was added?**

A: No. In the Compliance API activity feed, `group_member_addition_failed` means that a request to add members to a group failed, but some of the requested members may have been added before the failure occurred. Treat the event as a possible partial result: if the request named five people, some of them could be in the group now. Check the group's actual membership instead of assuming it is unchanged. The related type `group_member_added` records one or more members being added to a group. To list the failed requests:

```
GET /v1/compliance/activities?activity_types[]=group_member_addition_failed
```